Personal keys and service account keys can read a Claude Console organization's IP allowlist through the Admin API (beta), and the key chosen should meet two conditions. It should not be scoped to a workspace, and the account linked to it should have the admin role. There is also an account-level prerequisite: someone with an individual account in the Claude Console has to set up an organization before using the IP allowlist API.